**Questions a plant manager might ask before giving rates to Claude for Manufacturing**

*We use Cowork. Why is the plugin asking for our rates instead of reading them from a secret store?*
In Cowork a plugin can reach no environment variables and no protected per-organisation store. The Claude for Manufacturing plugin therefore offers a profile route, in which its `onboarding` skill records the rates. Lacking that route, every Cowork quote would block on labor, burden and margin, and every morning report would carry no price for downtime.

*Is there a stricter option?*
In Claude Code there is. Environment variables act as the encrypted/secret side of config there. They remain supported, and they take precedence over the profile route.

*Who can read rates stored through the profile route?*
Anyone at the plant with access to the plant's Claude memory, where the rates are held as plain text. The plugin states this trade-off openly, and `onboarding` mentions it before asking for a number.

*Where will the values be displayed?*
On the internal cost-basis sheet, on the internal margin line and as priced downtime in the morning report. They also appear once in the approval draft of `onboarding` step 10, for the plant to check.

*Has anything ever leaked to outsiders?*
The plugin's `secret-config.md` says yes, for both documents that leave the plant, though a rate was not involved either time. A customer quote once held a note on the margin rule applied and on a different rule for a named other customer. A supplier RFQ (request for quotation) package once carried the incumbent's unit price and purchase order number to the incumbent's competitors. The plugin applies an outbound document check to both kinds of document before they are sent.